An operations lead is writing a short guide for new analysts. Some of them will arrive with a clear mandate for the kind of company to look for, and others will have only a vague brief. She needs to explain what to type in each case.

Her guide covers `/source`, the deal-sourcing slash command in the private-equity plugin of Anthropic's anthropics/financial-services repository. The command takes a sector or criteria as its argument, meaning the text typed after the command name. Its argument hint gives an example, which would be entered like this:

```
/source industrial services in Texas $10-50M
```

When criteria are provided, the command tells Claude to use them. When none are given, it tells Claude to ask the user for four things: sector, size, geography, and deal parameters. An analyst with a vague brief can therefore type `/source` alone and answer those questions.